The marketing-monday skill in Anthropic's Small Business plugin draws on three inputs: growth numbers, customer reviews and a competitor scan. Its deliverable is a single merged brief that ends with three actions. The skill warns Claude, "Do not staple three reports together," and sets a test for failure: if the output runs as a growth section, then a review section, then a competitor section, with no connective sentence linking them, the brief has failed.